The metrics-review skill in Anthropic's product-management plugin gives Claude three instructions on output format. The scorecard, which lists each metric with its values and target, should be a table. Status indicators should be clear. The summary should be kept tight, with a stated benchmark for brevity: "the reader should get the essential story in 30 seconds."